# Reading a classifier line by line: Claude structured outputs in Python

The short program below uses the Python SDK to label one customer comment. It relies on structured outputs, the Claude Platform feature that makes a response conform to a JSON schema sent with the request.

```python
from pydantic import BaseModel

client = Anthropic()


class Classification(BaseModel):
    category: str
    confidence: float
    tags: list[str]
    sentiment: str


feedback_text = "Great product, but the delivery was slow."
response = client.messages.parse(
    model="claude-opus-5-6",
    max_tokens=1024,
    output_format=Classification,
    messages=[{"role": "user", "content": f"Classify this feedback: {feedback_text}"}],
)

print(response.parsed_output)
```

**`class Classification(BaseModel)`** declares the schema as a Pydantic model. Two of its fields, `category` and `sentiment`, hold strings. The `confidence` field is a floating-point number, and `tags` is a list of strings.

**`client.messages.parse(`** is the SDK method to call when the schema is a Pydantic class.

**`model="claude-opus-5-6"`** picks one of the supported models. Within the Claude 5 generation of Opus, Sonnet and Haiku, the other choices are `claude-opus-5`, `claude-opus-5-5`, `claude-sonnet-5`, `claude-sonnet-5-5`, `claude-sonnet-5-6` and `claude-haiku-5-5`.

**`max_tokens=1024`** sits beside `model` and `messages` as another argument to the same call.

**`output_format=Classification`** hands over the class itself. There are no parentheses after the name, because no instance is being created.

**`messages=[...]`** carries the comment in a normal user turn, with a brief instruction in front of it. The instruction never lists the four fields, since the schema already defines the shape of the answer.

**`response.parsed_output`** is where the program finds the classification once the call returns.